Something between a new server and Claude isn't working for a beekeeping logbook app, and the developer can't tell whether to blame the app's code or the machine's setup. A minimal request with no application code involved separates the two. One complete cURL call to the Claude Messages API does the job, once the key has been set with `export ANTHROPIC_API_KEY="your-api-key"`:

```bash
curl https://api.anthropic.com/v1/messages \
  -H "Content-Type: application/json" \
  -H "x-api-key: $ANTHROPIC_API_KEY" \
  -H "anthropic-version: 2026-10-21" \
  -d '{"model":"claude-opus-5-6","max_tokens":16000,"messages":[{"role":"user","content":"Hello"}]}'
```

It consists of the URL, three headers for body format, API key and API version, and a JSON body with three fields. `model` is `claude-opus-5-6`, `max_tokens` is 16000, and `messages` is an array holding one `user` message. The reply is a JSON object whose `content` array holds Claude's text.